**Leaving room for both reasoning and answer**

Sizing the output limit for the visible answer alone is a mistake once Claude is thinking, because the tokens spent on thinking draw from that same limit. For reference, 16000 is the figure chosen in the Claude Cookbook's Python notebook on extended thinking with tool use, whose requests to Claude Sonnet 5.5 include these values:

```python
model="claude-sonnet-5-5",
max_tokens=16000,
thinking={"type": "adaptive", "display": "summarized"},
```

The Messages API parameter to give that headroom is `max_tokens`.